**Cross-session messaging: version requirements**

Cross-session messaging, the Claude Code feature that lets Claude send text to your other Claude Code sessions, has two minimum versions. On macOS and Linux, including Linux running inside WSL 2, it requires Claude Code v2.1.224 or later. On native Windows, it requires v2.1.234 or later. Provider requirements also apply. A session that meets all the requirements has messaging on already, with nothing to enable.